A volunteer named Tobias keeps an old setup script for his astronomy club's software projects. Someone gave one of the club's code repositories a new name last spring, and the script still carries the old one. When it adds that entry through the beta Claude Tag API, the answer is HTTP 400 with the error code `repository_renamed`.

This code means that an added entry is a former name of a repository that is available to the organization. Tobias does not have to hunt for the new name, since the error supplies it. Its details, of type `BetaRepositoryRenamedErrorDetails`, hold `current_names`, a map whose keys are the outdated entries as sent and whose values are the repositories' current entries:

```json
{
  "current_names": {"<entry as sent>": "<current entry>"},
  "error_code": "repository_renamed"
}
```

He swaps each key in his script for its value and sends the request again.